# Onboarding checklist: a workstation for Claude Platform on AWS

Work through these items before writing code against Claude Platform on AWS with the beta SDK client.

**Install the package for your language.**

- Python developers run `pip install -U "anthropic[aws]"`.
- TypeScript developers run `npm install @anthropic-ai/aws-sdk`.
- Go developers run `go get github.com/anthropics/anthropic-sdk-go/v2/aws`.
- C# developers run `dotnet add package Anthropic.Aws`.
- Ruby developers run `gem install anthropic aws-sdk-core`.
- PHP developers run `composer require anthropic-ai/sdk aws/aws-sdk-php`.
- Rust developers run `cargo add anthropic --features aws` and `cargo add tokio --features macros,rt-multi-thread`.

**Handle a blocked pip install.** An `externally-managed-environment` error (PEP 668) can appear with Homebrew Python on macOS and in other externally managed Python environments. Run `python3 -m venv .venv && source .venv/bin/activate`, then repeat the install.

**Learn your SDK's credential option names.** The named AWS profile is `awsProfile` in TypeScript and PHP, `AWSProfile` in Go, `AwsClientOptions.AwsProfile` in C# and `Auth::Profile` in Rust. The API key is `apiKey`, `APIKey`, `AwsClientOptions.ApiKey` and `Auth::ApiKey` in the same order.

For explicit keys, TypeScript and PHP take `awsAccessKey` and `awsSecretAccessKey`, and Go takes `AWSAccessKey` and `AWSSecretAccessKey`. C# uses `AwsClientOptions.AwsAccessKey` and `AwsClientOptions.AwsSecretAccessKey`, while Rust pairs `Auth::provider()` with `aws_credential_types::Credentials`. The secret key is `aws_secret_key` in Python but `aws_secret_access_key` in Ruby.